**Q: A teammate suggests hashing the `models` array to identify a Claude rate limit group. I'd have used the label or the row's `id`. Who's right?**

None of the three holds up as a key in the Rate Limits API.

The `models` list changes when Anthropic moves a model between groups, so a hash of it would change while the group stays the same. The entry's top-level `id` differs for each organization, so one group appears under different values across organizations. The label `group.display_name`, such as `Claude Sonnet 4.x`, is for display only and might change; it also exists only on `model_group` entries, leaving other group types with nothing to match on.

Use `group.id` instead. This `rlg_`-prefixed identifier never changes and is the same in every organization and on every workspace override.